**`anthropic_beta_memory` content that agents also write**

`anthropic_beta_memory` manages a memory document in the Anthropic Terraform provider, and agents edit such documents during sessions. When the configuration manages the document's `content` too, Terraform can overwrite what the agents wrote. For any document that agents own, place this block in its resource:

```hcl
lifecycle {
  ignore_changes = [content]
}
```